**Pointing a Zoom App at an ngrok tunnel**

To develop a Zoom App locally, the developer enters the ngrok tunnel's address in several fields. The plain URL, `https://xxxxx.ngrok.io`, serves as the Home URL, goes into the OAuth Allow List and can optionally be the Share URL too. The Redirect URL for OAuth adds `/auth`, giving `https://xxxxx.ngrok.io/auth`. According to the Debugging Guide in the Zoom plugin for Claude, all of these fields sit on the app's Feature tab in Zoom Marketplace at marketplace.zoom.us.